**Q: I'm new to building agents on the Claude API and keep seeing compaction, tool-result clearing and memory mentioned together. What do they have in common?**

All three deal with context growth by keeping the agent's working set small enough that the context window doesn't fill. Compaction replaces a long conversation with a summary. Tool-result clearing drops old, re-fetchable tool results while keeping the record that each call happened. Memory lets the agent write notes to persistent external storage. Because the window stays uncrowded, models with a smaller 200K-token window don't stop mid-task on a rejected request, and models with a larger 1M-token window don't suffer degraded recall. Each of the three has first-party support in Anthropic's API.